Every organization that sets up Enterprise Frontier Safeguards (EFS, beta) on Claude Models on Google Cloud (Anthropic managed) goes through a stretch in which the new workspace should see only non-sensitive test requests. The reason is that the bucket chosen for the workspace may not be in effect yet, and Sealed Safety Data might be sent to Anthropic-managed storage in the meantime. No carve-out exists for organizations with a retention arrangement already in place: the warning explicitly covers those on Legacy Zero Data Retention (ZDR).